**Rescan or recheck after a plugin scan error**

Two kinds of errored content scan look alike but need different handling in the Plugins API. If the scan stopped short or its result is gone, you need a new scan, and `reason` reads `scan_did_not_finish`. If the scan could not run or its result cannot be obtained right now, hold off on other actions and check that result first by rereading the version a few minutes later. For this second kind, the `content_scan` object's `reason` is `scan_unavailable`.